`max_iterations` is the parameter of the `user.define_outcome` event that caps the grade-and-revise loop of an Outcome in Claude Managed Agents (beta). It defaults to 3, and its maximum is 20. The research-brief example in the Claude Cookbook sets it to 5, because the rubric there is strict and the writer agent needs room to revise. In Python:

```python
{
    "type": "user.define_outcome",
    "description": TASK,
    "rubric": {"type": "text", "content": RUBRIC},
    "max_iterations": 5,
}
```